**My single-organization key shows recent sign-ins in the Compliance API Activity Feed, but I can't find matching copies for autumn 2026. Will the older ones fill in eventually?**

No. A key restricted to one linked organization reads copies of sign-ins, sign-outs, and certain security setting changes that were recorded for the parent organization. The Activity Feed does not backfill those copies, and activities from before December 2026 have none.

Waiting or re-querying with the same key will not produce them. To read original activities rather than copies, call `GET /v1/compliance/activities` with a key for the parent organization and omit the `organization_ids[]` filter.